**Sales wants to email customers a direct approval link for Claude Linked billing so they can approve later in the week. Will that link hold up?**

It won't. The approval URL in Linked billing, a Claude Platform OAuth beta feature, contains a `request_uri` that comes from your back end's pushed authorization request to `auth.claude.com`. That value expires after 10 minutes, and it works only once even within that window. An emailed URL would be dead long before the customer opened it.

Point customers instead to the page in your product that has the "Link your Claude organization" button. Each click on the button should make your back end send a new pushed authorization request and redirect the browser using the fresh `request_uri`. Never reuse a `request_uri` from an earlier click.